**Briefing: Organizational Terminology and Style in the DeepL Plugin for Claude**

**The claim.** DeepL's Claude marketplace listing says: "Your organization's glossaries, style rules, and custom instructions are applied automatically, so terminology and brand voice stay consistent in every language." The listing therefore ties consistency of terms and voice to three kinds of organizational setting.

**The related tools.** Each of those three settings appears in the plugin's tool names. Glossaries have three tools: `list-glossaries`, `get-glossary-info`, and `get-glossary-dictionary-entries`. Style rules have two, `list-style-rules` and `get-style-rule`. Custom instructions have one, `get-custom-instruction`. Every one of these six names starts with either `list-` or `get-`.

**Language lookup.** Two further tools concern the languages themselves, `get-source-languages` and `get-target-languages`.

**Share of the toolset.** The DeepL plugin lists 14 tools in total. The six tools for glossaries, styles, and instructions, plus the two language lookup tools, make up eight of them. The other six are `correct-text`, `rephrase-text`, `translate-text`, `upload-document`, `get-document-status`, and `download-document`.

**Points to remember.** Automatic application of glossaries, style rules, and custom instructions is how the listing describes the plugin's behavior. Glossaries and style rules each have a `list-` tool, while custom instructions appear only in `get-custom-instruction`.